Claude Tag (beta) gives a user two ways to check results when it uses that user's own connectors, such as a calendar or drive, in a Slack channel. The user can review each response before it posts. Alternatively, the user can let auto mode post the response; auto mode runs a sensitive-content check and holds anything it flags for the user to review. Anthropic described both options in its Claude changelog on September 24, 2026.